# Memo to a product manager: what signing in with Claude gives a book club app

You asked what members would see, what we would learn about them, and whether we can ship on it. The answers follow.

**What we learn about a member.** After sign-in, the app receives an ID token, which identifies the person who signed in. What else it contains depends on the scopes we request. The `openid` scope produces the token. Adding `email` includes the member's email address, and adding `profile` includes their name. Neither addition works without `openid`. For meeting reminders and a greeting by name, we would ask for all three.

**What a member sees.** Claude shows an approval page. Our request would carry sign-in scopes only and omit the `connection_type` parameter, so it needs no organization and the page won't ask the member to select one. That changes for other kinds of request: Linked billing, for example, requires one of the person's Claude organizations.

**Running a staff-only trial.** The missing organization prompt doesn't prevent us from narrowing the audience. The app has a **Who can link** setting that can confine sign-in to members of our own organization.

**Whether it is ready to launch on.** Signing in with Claude is a Beta Service, which is prerelease software, and Anthropic cautions that it might not be suitable for production use. Its endpoints, parameters, and behavior can all change before the beta ends, so the schedule should leave room for rework. It is provided under the Service Specific Terms together with our agreement with Anthropic, such as the Commercial Terms of Service.